**Q: Why does `web_fetch` complain about a blocked site while `web_search` never mentions it? Claude Managed Agents, cloud environment, `limited` networking.**

The two tools treat an unlisted host differently. Since October 7, 2026, a cloud environment with `limited` networking has applied its `allowed_hosts` list to both. If the agent calls `web_fetch` on a URL whose host `allowed_hosts` doesn't match, the agent gets a `url_not_allowed` error result. `web_search` simply leaves out results from such hosts, so a search can look thin.

The extreme case is an `allowed_hosts` list with no hosts in it: `web_fetch` then returns no page and `web_search` returns no result. Adding a host to `allowed_hosts` lets both tools reach it, and it also opens that host to the sandbox.